**Citations with plain text sources in the Claude API**

Citations in the Claude API, which link Claude's statements to passages in your documents, are not limited to PDFs. They also work with plain text. The document block uses a source of type `text` with media type `text/plain`, and the text itself goes in `data`. In Python:

```python
{
    "type": "document",
    "source": {
        "type": "text",
        "media_type": "text/plain",
        "data": article_text,
    },
    "title": "earth_article",
    "citations": { "enabled": True }
}
```

The `title` and `citations` fields are written the same way as for a PDF.